**Certificates: comparing and revoking MCP tunnel CAs**

**Certificates** on a Claude Enterprise MCP tunnel's page is where an Owner compares your list of in-use certificate authorities (CAs) with the CAs that aren't revoked. The Owner revokes a CA that isn't on your list. If each one is on it, revoke nothing. To make room in that case, remove a cluster or host whose CA no other install shares. If none fits, or the tunnel has one install, contact your Anthropic account team. Research preview tunnels need release 3.0.0 or later.